Two developers at a game studio disagree about how to learn which source files rely on which others before a language port. One suggests letting a group of AI agents read every file and write down its imports, since that needs no tooling.

The dependency-map prompt in the Claude Code Migration Kit (`prompts/01-dependency-map.md`) rules that approach out. Its reasoning is that "you get a different map every run, and you can't verify a nondeterministic artifact." The prompt instead tells Claude to write a deterministic script, one that gives the same output each time it runs on the same code. The script parses the project's dependency mechanism, whether imports, include directives or build files, and emits one edge per line, an edge being a dependency of one file on another. The output forms the dependency map that orders the migration work.